# Decision guide: which marketing skill to use in Claude Cowork

In Claude Cowork, marketing work can run through a skill from the Marketing plugin or through a skill you save yourself. The choice depends on what you need at the end.

| You need | Skill | What it does |
|---|---|---|
| New copy for a channel | `/draft-content` | Drafts blog posts, social media, email newsletters, landing pages, press releases, and case studies, with channel-specific formatting and SEO recommendations |
| A check on existing copy | `/brand-review` | Reviews content against your brand voice, style guide, and messaging pillars |
| A plan for a campaign | `/campaign-plan` | Generates a full campaign brief with objectives, audience, messaging, channel strategy, content calendar, and success metrics |
| A task done by your own rules each time | A custom skill such as `/repurpose-webinar` | Runs with the standards you gave Claude |

The first three skills come with the Marketing plugin. A writer who needs a press release picks `/draft-content`, an editor holding a finished newsletter picks `/brand-review`, and a manager defining audience and success metrics picks `/campaign-plan`.

The fourth option suits work with house rules, such as your brand's word counts and voice references. Tell Claude those rules while doing the task, then ask:

```
Make what we've done in this task so far into a skill called /repurpose-webinar.
```

Review the skill, and save it if Claude hasn't already. You can then share it with teammates so every content writer starts from the same baseline.